**Q: To keep payloads small, my Python agent saves only the text blocks from each Claude Fable 5.1 reply and sends those back. A teammate says that's risky. Why?**

Because Claude Fable 5.1 conversations should be append-only. Every assistant turn belongs in the history exactly as the Claude API returned it, and that includes its thinking blocks. With the Anthropic Python SDK:

```python
messages.append({"role": "assistant", "content": response.content})
```

Once a turn is in the array, leave it alone between requests. The API runs a prefix check on thinking blocks: a block passes only while everything ahead of it is unchanged, meaning the system prompt, the tool list, and each earlier message. Don't count on a loud failure to warn you, either. A failed prefix check might produce a 400 error, and it might not.